**Can the API condense a conversation that it stores for you?**

It can't. A developer who lets the Claude Messages API hold the history between turns might expect to ask the server to shrink it as well, but that stored history only ever grows by appending. The feature in question is message threads, in beta under the `message-threads-2026-08-12` header and switched on by the `thread` field. Compaction is unsupported there in every form, including on demand: a request with `thread` that also sets the `compaction` parameter gets a 400. Summarizing is left to the application, which then opens a new thread.